A startup founder who builds his own internal tooling is deciding whether to write each Claude Code agent by hand or to describe it and let Claude draft the configuration. The AI-Assisted Agent Generation Template in the plugin-dev plugin (anthropics/claude-plugins-official) argues for generation and lists four advantages. It calls the approach comprehensive, saying "Claude includes edge cases and quality checks". It calls it consistent because it "Follows proven patterns". It calls it fast, summed up as "Seconds vs manual writing". It also calls it complete, since it "Provides full system prompt structure", the system prompt being the instructions that form the agent file's body. These are the template's own claims about its method. The same document also tells users to always validate generated agents and to refine them manually, so the founder plans time for both after the draft arrives.